**What can make a Managed Agents workflow run end?**

*I'm writing the state machine for our tracker. I also can't tell whether a paused run has to resume before it can finish.*

A workflow run in Claude Managed Agents (beta) is the background execution of a program that the agent wrote to run many agents. While it's running, five things end it:

- Its workflow completes.
- The agent stops it.
- It fails.
- Its lifetime passes.
- The session is archived.

A paused run, which is in the idle state, doesn't have to resume first. It can move straight to ended, for example when the agent stops it or the session is archived. Give your state machine an idle-to-ended transition as well as running-to-ended.